**I edited a Swagger annotation on my Java response class, and the schema sent to Claude didn't change. A Jackson annotation on that member sets the same thing. Related?**

That explains it. The Claude Java SDK reads both Jackson Databind annotations and Swagger Core (OpenAPI 3) annotations when it derives a structured outputs JSON schema from a class. When one of each sets the same schema field, the Jackson annotation takes precedence, so your Swagger edit is overridden. Change the Jackson annotation instead, or remove it.

The rule concerns conflicts over one schema field. Annotations that set different fields aren't in conflict:

```java
@JsonPropertyDescription("The day the article appeared")
@Schema(format = "date")
public String publicationDate;
```

In this example Jackson supplies the description and Swagger supplies the format.